**Designing feedback into a Claude agent**

File edits, API calls and user interface interactions all produce results that Claude needs to observe. The developer's part is to supply two things for that purpose: tools that expose the results and instructions that direct Claude to look at them. One question guides this work and should be asked every time an agent is designed with Claude: "How will Claude know if this action worked?"